Claude Tag acts with its own service accounts when it works in a Slack group DM, which is a direct message among several people. The work is billed to the organization and not to the seat of the person who asked. A one-to-one DM with Claude is different: for a user who has connected a Claude account, that conversation runs on the user's own account.